Priya leads security for a small online shop. A colleague wants an agent to fix production errors overnight, and she asks who approves its commands at 3am.

In the Sentry autofix quickstart (`managed-agents/sentry-autofix` in the anthropics/claude-quickstarts GitHub repository), nobody does. A webhook starts each Claude Managed Agents session and no one watches it, so the agent's shell runs without per-command approval. The checkpoint is the pull request, which a person reviews and merges.

Her concern has a basis: the sandbox reads error text that anyone who can send the service a request can write. Four things bound what an injected instruction could do:

1. A ruleset on the base branch.
2. The host server, not the agent, opens the pull request.
3. Credentials stay outside the sandbox.
4. The environment has no route out except to GitHub, package registries and the Sentry MCP server.